**Side tasks in their own session, and where their requests go**

Halfway through a billing refactor on a remote build server, Dmitri wants Claude to look into a flaky test without filling the main conversation. He used to open a second session himself and paste the findings back.

His company runs a third-party (3P) deployment of Claude Desktop, which gained nested sessions in v3.1623.0 (2026-10-20). In the Code tab, for local and SSH sessions, Claude can start a task in a separate session. That session appears under the original one in the sidebar and reports back to it, so the test investigation returns to the refactor without copying.

Whoever watches model traffic at Dmitri's company should know that each nested session sends its own requests to the organization's inference provider.